Priya builds MCP servers and keeps a browser-based debugging tool open all day. She wonders why a local web page needs a secret token at all, since it "just shows tool results."

The tool is the MCP Inspector (v2), and it does much more than display output. It is a developer tool that holds real credentials and starts real processes. The page in her browser is only the front end. Behind it sits a Node server that owns the MCP connections and can launch stdio processes whenever it is asked to. Anything able to command that backend could start programs on her machine. The backend's API token is what separates that process-spawning capability from everything else that can reach the port, so Priya should leave the token check enabled and be careful about who can reach the port.